**Claude Platform on AWS: feature coverage**

Claude Platform on AWS is operated by Anthropic and has same-day parity with the first-party Claude API. Generally available (GA) there are Message Batches, the Files API, the Models API, `inference_geo` data residency, web search, web fetch, code execution, Agent Skills and programmatic tool calling, none of which Amazon Bedrock supports. In beta, matching the Claude API, it offers message threads, the advisor tool, the MCP connector, self-hosted sandboxes and OpenTelemetry API spans.